**Is port 8080 the default for the Claude Managed Agents server we host ourselves? I wrote our client config around that and nothing connects.**

No. Out of the box, a self-hosted Claude Managed Agents server listens on `127.0.0.1:8400`. The listening address comes from the `server.addr` setting, which is the `addr` key inside the `server` section of the YAML settings file. To pick another address, edit that key and restart the server:

```yaml
server:
  addr: 0.0.0.0:8400
```

The matching environment variable is `CMA_SERVER__ADDR`, and it overrides the file when both are set. To see which value took effect, read the startup log, which prints a line such as `server.addr=0.0.0.0:8400 (file)` showing the value and where it came from.